A chess coaching app sends games to an engine for deep analysis. Its first reply to Claude's tool call includes the engine's early verdict, "White is winning," along with comments from the uploaded game file. The developer worries that the coach will report that verdict as final.

The worry is justified for async tools on the Claude API. On models that support async tools, a first running result (a `tool_result` with `"status": "running"`) that reads like a final outcome can lead Claude to treat the call as finished. That first result should be short, say that the work is still running, and leave out text from sources that the application doesn't control, such as those uploaded comments.

```json
{
  "type": "tool_result",
  "tool_use_id": "toolu_01",
  "content": "Started job 31. The analysis is still running.",
  "status": "running"
}
```

The engine's evaluation belongs in late results, which are later `tool_result` blocks with the same `tool_use_id`.